**Q: I'm hooking up DBHub to my Claude Agent SDK script, and I'd really rather not paste my Postgres password into `dbhub.toml`. Is there a way around that?**

Yes. Write a placeholder in the file and keep the real connection string in an environment variable:

```toml
[[sources]]
id = "production"
dsn = "${DATABASE_URL}"
```

DBHub, the MCP (Model Context Protocol) database server, resolves `${DATABASE_URL}` from the process environment when it loads its config, so the connection string stays out of `dbhub.toml`. Set the variable before you run the Agent SDK script, replacing the placeholder values with your own database details:

```bash
export DATABASE_URL=postgresql://user:password@localhost:5432/mydb
```